**Q: I'm new to all this. My understanding is that the big difference between an AI agent and ordinary software is that the agent doesn't sit waiting for a person to tell it what to do. Is that how Anthropic's 2026 State of AI Agents Report sees it?**

Yes, that matches the distinction the report draws. The 2026 State of AI Agents Report describes traditional software as software that waits for human input. Agents, by contrast, do three things autonomously: they reason through problems, they make decisions, and they take action. The report also gives a sense of the range of work involved, saying that agents handle everything from multi-step coding workflows to cross-functional business processes, meaning processes that span more than one function of a company.